The full review memo is the default output of the vendor-agreement-review skill in Anthropic's claude-for-legal commercial-legal plugin. The skill names two places where the memo goes. One is the record in the team's contract lifecycle management (CLM) system. The other is the Drive folder named in the house-style section of the team's practice profile, the file at `~/.claude/plugins/config/claude-for-legal/commercial-legal/CLAUDE.md`.